**The formatter that never fired**

Mei's repository is set up for Claude Code. Its `.claude/settings.json` defines hooks she wrote to run the formatter, and its `.mcp.json` holds her team's MCP configuration. When she asks Claude in a Slack channel to work on the same repository, the pull request arrives unformatted and nothing from `.mcp.json` is available.

This is how Claude Tag sessions behave. After Claude clones a granted GitHub repository, only part of its Claude Code configuration takes effect. Hooks in the repository's `.claude/settings.json` don't run in the session, and the repository's `.mcp.json` is never loaded.

What does load is `CLAUDE.md`, `.claude/CLAUDE.md`, `.claude/rules/*.md`, and skills in `.claude/skills/`. Mei can state the formatting expectation in `CLAUDE.md`, which Claude reads as project context and follows as guidance, rather than counting on the hooks to run there.